One confirmation, not three, is what a financial advisor is asked for when a prospect's intake documents are ready for the CRM in Anthropic's Claude for Financial Advisors plugin. A single summary from Claude describes the batch: outputs A, B and C (the Prospect Summary, Analyst Handoff and What-to-Expect Memo) go either onto a confirmed existing contact or opportunity, or onto a newly created contact. Where several CRMs are connected, the destination is whichever the advisor named as book of record. The prospect-intake skill defines this as Step 5, its CRM step.